**I have maybe three tools Claude needs constantly and dozens it rarely touches. How do I keep cache hits without loading everything up front?**

Keep the three core tools always loaded, cache them with `cache_control`, and use `defer_loading` for the rest. In the Claude API, deferred tools are not included in the system-prompt prefix. When Claude discovers one through tool search, its definition is appended inline in the conversation history as a `tool_reference` block.

Because the prefix is untouched, prompt caching is preserved. The conversation starts with your small cached set, Claude finds additional tools as it needs them, and every turn keeps the same cache hit. Editing tool definitions between turns, by contrast, invalidates the tools, system and messages caches.